**How a Skill's files travel to the Claude API**

Uploading the contents of a new Skill to the Claude API is done with a multipart form. The request to `POST /v1/skills`, the beta Create Skill endpoint, declares `Content-Type: multipart/form-data`, and its body parameters are form-data fields. The field that holds the uploads accepts an array of files and is named `files[]`, with the square brackets as part of the name. The relevant curl arguments look like this:

```bash
-H 'Content-Type: multipart/form-data' \
-F 'files[]=@/path/to/file'
```